A prompt does not have to say "check your notes first" for Claude 4 and later models to do so. They look in the memory directory on their own ahead of a task, save new findings under `/memories` as the task proceeds, and reread those files in future conversations to resume where things stood. This behavior applies when the memory tool is enabled in the Claude API request, with the application running the requested operations.